**Q: Legal wants links to whatever terms cover Enterprise Frontier Safeguards before they sign off. What do I send them?**

Tell them first that Enterprise Frontier Safeguards (EFS) on Claude Platform on AWS is in beta and is made available under your organization's agreement with Anthropic. Examples of the terms in that agreement are:

- the Internal use only terms
- the Commercial Terms of Service: https://www.anthropic.com/legal/commercial-terms
- the Service Specific Terms: https://www.anthropic.com/legal/service-specific-terms

Those three are examples and not necessarily a complete list. Your own agreement with Anthropic is what governs the use of EFS, so send that along with the links.